When Claude Code does its work on remote infrastructure rather than on a developer's computer, the session is called a cloud session. Anthropic manages the infrastructure that hosts it unless the session has been routed elsewhere. An organization with a self-hosted environment can have sessions routed to that environment, and in that case the work runs there. Both arrangements go by the same name: a Claude Code cloud session.